Before a claims screen can run, three things must be known: where the claims are, which quarter's rules apply, and which program they belong to. The claims go in `corpus.duckdb` using the six canonical tables from `claims-schema.sql`. A quarter value like `2026q3` selects the NCCI/PFS rule set for citations, and the line of business is given as `medicare` or `medicaid`. These are the inputs of the `fraud-detection` skill in Anthropic's anthropics/healthcare repository.